Replacement, not merging, is the result when an extra value in an Anthropic PHP SDK request has the same name as a documented parameter. In the body, the documented parameter is overwritten entirely, along with anything nested inside it; this is how `extraBodyParams` behaves. For headers, your value takes over even where the SDK supplies a default; this is how `extraHeaders` behaves. Not every header can be overridden, though. `Authorization` is one example: with a token from Workload Identity Federation or a CLI sign-in, the SDK sets it on its own. Both options are passed through `RequestOptions::with()`.